**Q: I'm writing error handling for the Claude Code Managed Settings API. Which specific error codes should my client recognize?**

The beta API defines five. Four come with HTTP status 400: `cmek_feature_unsupported`, `rbac_group_order_limit_exceeded`, `settings_document_limit_exceeded` and `settings_history_limit_exceeded`. The fifth, `rbac_group_managed_settings_not_found`, comes with HTTP status 404.

Every one of these errors has a `details` object of a matching type that carries the same `error_code` value. The types are `BetaCMEKFeatureUnsupportedErrorDetails`, `BetaRBACGroupOrderLimitExceededErrorDetails`, `BetaSettingsDocumentLimitExceededErrorDetails`, `BetaSettingsHistoryLimitExceededErrorDetails` and `BetaRBACGroupManagedSettingsNotFoundErrorDetails`. A `BetaCMEKFeatureUnsupportedErrorDetails` object, for instance, holds:

```json
{"error_code": "cmek_feature_unsupported"}
```